**We rotated our encryption key last month, and now I'm restoring an older database backup of self-hosted Claude Managed Agents. Do I just put the old key back?**

No, swapping the old key in as the only key isn't the procedure. When the encryption key has been rotated since the backup was taken, the server needs both keys, either in its Secret or in its `.env` file. Two settings hold them:

- `CMA_STORE__CREDENTIALS_ENCRYPTION_KEY` gets the newest key.
- `CMA_STORE__CREDENTIALS_ENCRYPTION_KEYS_RETIRING` gets the key that your server had at the time of the backup.

Put both values in place when you start the server of the release that the backup came from. The newest key stays in the main setting, and the backup-era key goes in the retiring one.